# How to lay out safety analyses with the clinical-trial-protocol skill

These steps follow what Anthropic's clinical-trial-protocol skill (anthropics/life-sciences) asks Claude to write in Section 9.4.4, Safety Analyses.

1. **Set the population.** Use the Safety population, which is everyone who received at least one dose, or a partial dose, of the study intervention. Analyze participants as-treated, by the treatment they actually received. Its size is the denominator for adverse event (AE) tables.
2. **Code the events.** Code every AE with MedDRA by System Organ Class (SOC) and Preferred Term (PT), and sort by decreasing frequency.
3. **Build the summary table.** Give the number and percentage of participants with any AE, treatment-related AEs (Possible, Probable or Definite relationship), Grade 3-4 AEs by CTCAE grading, serious AEs (SAEs), AEs leading to dose reduction, AEs leading to treatment discontinuation, and fatal (Grade 5) AEs.
4. **Keep the arm comparison descriptive.** Run no formal statistical tests, although a risk difference may be calculated if clinically relevant.
5. **Add separate tables.** SAEs get their own detailed table, and AEs leading to discontinuation get another.
6. **List deaths individually.** Each listing carries a narrative with the cause of death, the relationship to the intervention and the timing relative to the last dose.
7. **Present laboratory data.** Shift tables move from baseline CTCAE grade to worst post-baseline grade for hemoglobin, ANC, platelets, creatinine, ALT, AST and bilirubin. Define a Potentially Clinically Significant (PCS) threshold for each parameter; the skill's examples are hemoglobin <8 g/dL, ANC <1.0 × 10^9/L and ALT >3× ULN.

The optional Evaluable population, with valid baseline and post-baseline measurements for a specific endpoint, serves sensitivity analysis for that endpoint.